After each reply from the Claude Messages API, a conversational program does the same bookkeeping. It copies the reply's `content` array, exactly as received, into a new `assistant` message. It appends that message to `messages`, appends what the user says next as a `user` message, and sends everything from the first turn onward. A third request thus contains five messages if the conversation began with one `user` message. This repetition is necessary because the Messages API is stateless by default.